**`/plugin-name:skill-name` in the Claude Agent SDK**

The form `/plugin-name:skill-name` invokes one skill from a plugin directly. A skill is a capability packaged in a Claude Code plugin, and Claude also invokes such skills autonomously when they are relevant, so the direct form is an additional route. For a plugin called `my-plugin` with a skill called `greet`, the Claude Agent SDK prompt is:

```text
/my-plugin:greet
```